A backend lead at a ticketing startup asks what would happen if his payment provider's token were set up for the wrong website by mistake. He wants the list of permitted destinations written down next to the token, on a machine he controls.

The self-hosted Agent Proxy for Claude Code does this through secret references, where claude.ai holds only `secret:<id>` and the real value stays on the proxy's side. Each id names an entry in the proxy's secrets file, and each entry has an `allowed_hosts` list:

```yaml
example-api-token:
  material: file:/etc/agent-proxy/secrets/example-api-token
  allowed_hosts: [api.example.com]
```

The proxy adds the value only to requests going to a host in that list, here `api.example.com`. Any other request that needs the value is refused. The host must also appear in the **Allowed websites** field of the connector on claude.ai.